The operations director at a biotech startup hears in a meeting that "someone already sent in our application" to one of Anthropic's verification programs. She wants to confirm that it happened and learn which program was meant before she files a duplicate.

Her administrator can check the Compliance API activity feed. A call to `GET /v1/compliance/activities` returns a `verification_program_application_created` activity when an organization has applied to a verification program. The program itself is identified by `program_slug`, a string field on that activity, and an `actor` field is included as well.

```bash
curl -g "https://api.anthropic.com/v1/compliance/activities?activity_types[]=verification_program_application_created" \
    -H 'anthropic-version: 2026-10-21' \
    -H "Authorization: Bearer $ANTHROPIC_COMPLIANCE_API_KEY"
```

Reading `program_slug` in each returned entry tells them which programs the organization applied to. A short page is not proof of the end of the list; only `has_more` being `false` is.